**Not every Claude Desktop configuration key fits every deployment**

An administrator building a Claude Desktop policy for Cowork (local mode) under the Claude Enterprise HIPAA configuration may look up keys in the Claude Desktop configuration reference. That reference is written about third-party deployments, where Claude Desktop runs on third-party platforms, so part of what it lists takes effect only in those deployments. Two keys in that third-party-only group are `allowedEgressHosts` and `otlpEndpoint`.